**Annotated session: one privileged `ant` login, command by command**

Rosa administers her company's organization on Claude Platform. Her shell exports `ANTHROPIC_BASE_URL`, which names an internal gateway, and she does everyday work on an `ant` CLI profile called `default`. A profile is a named, stored login. She needs a second one carrying `org:admin`, the privileged OAuth scope for organization-administration endpoints.

```sh
ant profile list
ant auth login --profile admin --admin --base-url https://api.anthropic.com
ant profile set base_url https://api.anthropic.com --profile admin
ant profile activate default
env -u ANTHROPIC_BASE_URL ant --profile admin models list
```

**Line 1.** The list marks the active profile with `*`. Rosa sees the mark on `default` and remembers it.

**Line 2.** `--admin` needs `ant` 1.39.0 or later. It adds `org:admin` to the scopes a login already requests, so other commands keep working, unless the profile already stores `org:admin` alone. She avoids `--scope "org:admin"`, which would replace those scopes with that single one and produce a token that can't call Claude. `--base-url` keeps the login off the gateway.

**Line 3.** A profile that already exists keeps the base URL of its first login, so she sets the address explicitly.

**Line 4.** Naming `admin` at login made it the active profile, and this undoes that. Had nothing been marked, or had `admin` itself carried the `*`, she would activate some other listed profile. With no other profile at all, the fallback is `env -u ANTHROPIC_BASE_URL ant auth logout --all`, which removes every profile and credential.

**Line 5.** Each command on `admin` begins with `env -u ANTHROPIC_BASE_URL`, so the privileged token doesn't reach the gateway.